The phrase "adds no cost" describes dollars and nothing else when `/claude-api latency-optimize`, the claude-api skill's latency workflow, applies it to a change. It makes no statement about the answers a Claude API application returns. Whether the change is free, safe or incapable of altering answers is a separate matter, and the workflow makes none of those claims before the project's eval, which checks answer quality, has confirmed them.